**Q: When a new AI model launches, I look at its published scores to decide whether it's better for my lab work. Isn't that enough?**

Published scores are a weak guide here. AI Fluency for Scientists (beta), a Claude Academy course, points out that new models come out often and that their public scores say little about your own work. It recommends building a personal benchmark: a repeatable way to measure whether AI is getting better at the tasks you care about. The one you build in the course has five tasks. With it, you can tell in minutes whether a newly released model is better at your work. The course also has you decide in advance what you will do when it is.